List Invites (`GET /v1/organizations/invites`) in the Claude API returns an object with four fields. `data` is an array of `OrganizationInvite` objects. `first_id` and `last_id` are each a string or null and hold the first and last ID in `data`. `has_more` is a boolean that indicates whether more results exist in the requested page direction.